Code that grabs the opening block of a reply and treats it as the answer can break on Claude Opus 5.6, since a `thinking` block may sit in that position. The dependable approach is to walk every block and test its type. This Python Messages API example keeps only blocks whose `type` is `"text"`:

```python
response = client.messages.create(
    model="claude-opus-5-6",
    max_tokens=16000,
    messages=[{"role": "user", "content": "..."}],
)

for block in response.content:
    if block.type == "text":
        print(block.text)
```